# Two pairs of Claude API features with similar names

Claude Platform uses the word "budget" for two features and a system message for two purposes. Keeping each pair apart saves time when reading a request or planning one.

## The two budgets

**`budget_tokens`** is a parameter of extended thinking in the Claude API. It comes with requirements of its own, which the Extended Thinking page on platform.claude.com sets out along with the other parameters and usage examples.

**A task budget** is a budget that the model itself can see, and the model paces its work to it. Task budgets are enabled with a beta header and work on a list of supported models. The Task Budgets page defines what the budget counts and what happens once it is used up.

When a colleague asks for "a budget", find out whether they mean the extended thinking parameter or the allowance that the model paces itself to.

## The two uses of a system message

**A mid-conversation system message** is a system message appended after a conversation has started. Only the models that accept such messages can receive one. A turn-scoped kind exists with a separate beta header, and the feature's page describes the effect on the prompt cache.

**Per-message effort** is also requested through a system message, together with a beta header, but its purpose is to set effort, the Claude API control whose levels trade cost against quality. Its rules cover where the message has to be placed, when the change begins to apply and how long it lasts. It also has its own errors, restrictions, and supported platforms and models.

Check support for these two separately, because each feature states its own model support.